**Headshot Refinement and Batch Editing in Adobe for Creativity: A Comparison**

Adobe Creative Cloud tools for images, vectors, design, and video are brought together in Adobe for Creativity, a plugin found in the Claude marketplace. Two of the uses on its listing concern photographs: polished headshots and batch photo editing. Their example prompts are built differently.

| | Polished headshots | Batch photo editing |
|---|---|---|
| Example prompt | "Use portrait refinement to edit these headshots." | "Batch edit these photos — make them warm, consistent, and cinematic." |
| Material named | Headshots | Photos |
| What the prompt specifies | A method, portrait refinement | A look: warm, consistent, and cinematic |

The headshot example tells the plugin which approach to use. It names portrait refinement and says nothing about color or mood. The batch example works from the other direction by describing how the finished photos should look, using three adjectives. One of those adjectives, "consistent," concerns how the photos relate to one another.

The two prompts also share a feature. Each refers to its material in the plural, "these headshots" and "these photos," so each request covers more than one image. A person with a set of headshots can start from the portrait refinement wording, and a person who wants a group of photos to share a style can start from the batch wording.